At nine in the morning, a helpdesk lead at a hospital supplier hears that the Claude apps gateway was redeployed with a changed policy. By ten, staff report that Claude Desktop looks just as it did yesterday, and he suspects the deployment failed.

The delay is expected. Claude Desktop gets its configuration from the gateway's bootstrap response, which it fetches when it starts, so most settings take effect only at the next start. Anyone whose app was closed during the redeploy gets the change when they open it. An app that was already open checks for a changed response every 10 minutes by default, but it applies just a few settings without a restart. For the rest, the user keeps the previous configuration until the app restarts. The helpdesk lead can tell staff to restart Claude Desktop to pick up the new policy.